Raj has spent an afternoon ruling things out and still can't tell whether his test passed. He is a contractor setting up a Claude Code self-hosted environment (public beta on Team and Enterprise plans) so that a client's cloud sessions run on runners in the client's network.

The runner's log has no `auto mode server check` line, which would say whether auto mode's server-side classifier review reached the session. Raj confirmed that the command ran in auto mode with Claude Code v2.1.341 or later on runner and session. The proxy isn't rejecting requests that ask for the review, the wrapper script keeps file descriptor 3 attached, and neither relevant `[runner:warn]` line appears.

With none of these checks finding the cause, he should report an issue and include the session's ID. The ID is in the session's claude.ai/code URL; the runner's log shows it with `cse_` in place of the `session_` prefix.